**Method and path of Retrieve API Key (Admin API)**

The Retrieve API Key endpoint of Anthropic's Admin API uses the HTTP method GET on the host `https://api.anthropic.com`:

```
GET /v1/organizations/api_keys/{api_key_id}
```

Its path parameter, `api_key_id`, is a string holding the ID of the API key to look up. Calls require an Admin API key, and the response gives information about that single key in your organization without its secret value.